**I've trained a YOLO model and need it in TensorRT and CoreML. The Ultralytics YOLO plugin for Claude handles those formats, correct?**

Correct. The yolo-export skill in the Ultralytics YOLO plugin is for exporting or deploying Ultralytics YOLO models, either in Ultralytics Platform or in code, and its listing names both TensorRT and CoreML. Other named formats include ONNX, Core AI, OpenVINO, LiteRT and NCNN.

The skill covers the Export tab in Platform, the `yolo export` command in the `yolo` CLI, and the `model.export()` method in Python code. You can use whichever of those matches how you work.